**Deciding how to split a growing Skill into files**

As an Agent Skill gains content, its author can move material out of `SKILL.md`, the main instruction file, and leave links behind, so that Claude reads the moved files only when the task calls for them. The split can separate an overview from detailed guides, one domain from another, or basic cases from advanced ones. Anthropic names these options high-level guide with references, domain-specific organization and conditional details, and groups them as the progressive disclosure patterns.